Keeping the workspace ID out of application code is possible when using Claude Platform on AWS from TypeScript: set the `ANTHROPIC_AWS_WORKSPACE_ID` environment variable. The alternative is to hand the value to the client's constructor as `workspaceId`. Both routes configure the same Anthropic TypeScript SDK client, which is offered in beta and installed like this:

```bash
npm install @anthropic-ai/aws-sdk
```

That client is called `AnthropicAws`.